Porting a Claude Admin API call from the Python SDK to the `ant` CLI takes two spelling changes. The dots between nested resources turn into colons, and underscores turn into hyphens. An accessor such as `client.beta.organization.workspaces.members` therefore maps to `:workspaces:members`, while `service_accounts`, `rate_limits` and `api_keys` map to `:service-accounts`, `:rate-limits` and `:api-keys`. Each suffix attaches directly to the root command, `ant beta:organization`. Service account commands also need an `org:admin` OAuth token, because they reject API keys.

```bash
# Python: client.beta.organization.service_accounts.list()
ant beta:organization:service-accounts list
```